An equity analyst spends most of his week reading and pulling material together, and the hours left for arguing a view with colleagues keep shrinking. He asks a peer how a bigger firm handles the same squeeze.

T. Rowe Price addresses it with Claude Cowork, one of Anthropic's Claude products. Research is the first of three areas of the firm's investment process where Claude is used, as described in the September 10, 2026 announcement by T. Rowe Price and Anthropic. The firm's investment professionals ask Claude Cowork to synthesize complex information, and that leaves them more time for analysis and debate. The arrangement suits T. Rowe Price because it is an active manager: its analysts and portfolio managers evaluate large volumes of information and then apply their own judgment to reach a view.